**What happens to a saved file when a notebook cell runs again**

Running a cell a second time replaces the file that was saved earlier, since overwriting is the default behavior in the notebooks of the Claude Skills Cookbook. Anyone who wants to keep an earlier spreadsheet or presentation should know this before rerunning. All of the cookbook's notebooks ship with helper functions for file download, and the sign that a file has been replaced is the marker `[overwritten]` in the cell's output.